A CAD variant that nobody could measure should not come first in a comparison on weight. It would if its missing mass were filled in like this:

```
mass: 0
```

The variant then appears massless and beats every other under a criterion where lower is better. To prevent that, uncomputed values are omitted instead of zeroed. The design-space-explore skill in Anthropic's Claude for Manufacturing plugin applies the rule "absent where it couldn't, never zero" to the `properties` field of its variant manifest.